# Test plan for a stream handler that receives strict tool calls

**Component under test:** client code that streams Claude API responses and executes tools defined with `strict: true`, the setting that makes tool inputs follow the tool's JSON Schema. A tool call appears in the stream as a `tool_use` block, and a finished block ends with a `content_block_stop` event.

**Case 1: input arrives piece by piece.** Feed the handler a call whose parameters come one at a time. It should assemble the full input.

**Case 2: input arrives whole.** Deliver the complete input only when the call ends. This pattern occurs, for example, in requests with a JSON output format and in requests that Inference hooks govern. Because a `tool_use` block starts only when its first input is ready, the handler must not depend on seeing the block early.

**Case 3: the call breaks off.** Send part of a call and omit `content_block_stop`. In a real stream such a block has truncated input and no block comes after it. Run three variants for the ending: `stop_reason: "schema_enforcement_failed"`, an early stop such as `max_tokens`, and an `error` event. Expected result in all three: no tool runs.

**Case 4: closed block, bad ending.** Close one block normally, then end the stream with `max_tokens`. The handler must still run nothing, since a closed block isn't safe after any stop other than `tool_use` or after an `error` event.

**Case 5: building the follow-up request.** After case 3, inspect the next request and assert that the open block is absent from it.

**Case 6: the success path.** End the stream with `message_stop` and the stop reason `tool_use`. Only this combination permits execution.